Embedded watermarks and Content Credentials (C2PA) are the two complementary techniques used to mark content that Claude generates or processes. The first applies to text: a supported Claude model weaves an imperceptible watermark into the text it generates. The second applies to files: where supported, signed provenance metadata following the C2PA (Coalition for Content Provenance and Authenticity) standard is attached to a file that Claude generates. Some platforms or features may not support one of these marking types.